It is early afternoon, and a scientist has finished describing her machine's tools in a file for Claude. She wants to know what comes next and whether she can see results before leaving for the day.

In the Binder Gauntlet quickstart, from Anthropic's `anthropics/life-sciences` repository, three steps follow the writing of `TOOLS.md`, the file that tells Claude how to call each tool. She starts Claude Code in the working folder, `~/binder-run`, pastes in the guide's setup check, and fixes anything it reports. Next she pastes the guide's design brief, which starts the design run. The guide says a first run takes about an hour on one GPU, so the afternoon should be enough if the setup check turns up little. When the run ends, she reviews the results in three files: `report.md`, `designs.csv` and `dossier.md`.